The figure of 700-plus downloads, by people at startups, scaleups, other funds, legal firms and huge enterprise companies, was current when Airtree Partner Jackie Vullinghs gave it to Anthropic. To her, the spread showed that wanting to get up to speed on such tools "cuts across company stage, sector, and roles." The item being downloaded was the internal Claude Cowork onboarding course that the venture fund Airtree had published.